**I tried deleting a Code Artifact ID that I expected to be missing, and the Claude Compliance API gave me a 403 saying `deletion_not_allowed`. Why wasn't it a 404?**

The Delete Code Artifact endpoint, `DELETE /v1/compliance/apps/code/artifacts/{artifact_id}`, normally answers 404 for an Artifact that doesn't exist, belongs to another parent organization, or was already deleted. There is one condition that changes this: when the server cannot delete in every organization that your API key reaches, it returns 403 with error code `deletion_not_allowed` in place of that 404.

So your error handling for this endpoint should cover both outcomes, 404 and 403 with `deletion_not_allowed`.